A warehouse supervisor opens a stock dashboard daily but never revisits the conversation that built it. Will it vanish with that chat?

In Claude Desktop on third-party (3P) 20.10192.0 or later, a live artifact (interactive page), design, or deck survives its chat's automatic deletion if the user or Claude opened or changed it within the `chatSessionRetentionDays` period. The app deletes it once nobody has opened or changed it for that period. Earlier versions delete it with the chat, even if it's in use.

While a scheduled task's run is due or under way, the app keeps these artifacts up to 30 days longer. Version 20.12914.0 or later also keeps them, for no more than the same 30 days, after a scheduled task's run fails, or starts without one of the task's folders or the bootstrap server's settings, until a run of that task ends well.